**"Analyze Microsoft": a vague prompt and its rewrite**

"Analyze Microsoft" is too vague a financial prompt for Claude. It could trigger retrieval of hundreds of data points across multiple years, and Claude cannot tell whether valuation metrics, operational performance or competitive positioning is wanted. A good version reads: "Using Daloopa, retrieve Microsoft's (MSFT) revenue, operating margin, and free cash flow for Q1 2023 through Q4 2024, then calculate year-over-year growth rates." It names the data source (the Daloopa integration), the ticker, the metrics, the period and the calculation.